Sixteen models, running from Claude Sonnet 4.6 and Opus 4.6 up to Fable 5.2, make up the longer Bedrock list for condensing old turns and keeping recent ones exact. In full: Claude Haiku 5.5; Sonnet 4.6, 5, 5.5, 5.6; Opus 4.6, 4.7, 4.8, 5, 5.5, 5.6; Mythos 5.1, 5.2; Fable 5, 5.1, 5.2. Claude Mythos 5 is not on it. The list belongs to Amazon Bedrock (bedrock-runtime), which provides keep-tail compaction in beta via InvokeModel.